Runner tools are the tools that the Claude SDK tool runner (beta) executes while it automates the agentic loop, and they do not all have to be written from scratch. Each SDK that has the runner, namely Python, TypeScript, Java, Go, Ruby, PHP and C#, can convert the tools offered by an MCP server into runner tools. Writing your own bridge between the MCP server and the runner is therefore unnecessary in these seven languages.